**Reviewing a role on Claude Platform on AWS that has `aws-external-anthropic:*` on one workspace ARN. I take it encryption keys and telemetry are entirely out of its reach?**

Not entirely. The workspace ARN constraint does filter out the encryption key actions and the account-scoped telemetry destination actions, but two abilities remain.

First, through `UpdateWorkspace` the role can attach an encryption key to its own workspace, provided the key is already registered. Second, if it has the ID of a telemetry destination, the role can add its own workspace to that destination, or take the workspace off it. Both abilities concern only the workspace named in the ARN.